"From 0 to 1: How Zingage Built AI-Powered Home Care on Claude" is an Anthropic webinar that is available on demand. In it, Victor Hunt, co-founder and CEO of the home care platform Zingage, explains how his company architected and deployed Claude, taking it from prototype to production in regulated healthcare. The session covers what worked, what didn't, and how the team built trust in a high-stakes care delivery context.